Pieter has inherited a rollout of Claude Desktop on 3P (third-party) from a colleague who left the engineering consultancy. Everything was set up through Microsoft Foundry, so he assumes that the text employees type is processed somewhere on Azure. Then he notices that the model deployment uses the option called Hosted on Anthropic.

That option changes where inference happens. A Microsoft Foundry Claude deployment hosted on Anthropic sends prompts and completions to Anthropic's own infrastructure for inference. The other option, Hosted on Azure, runs inference in an Anthropic-operated service on Azure infrastructure instead, though not in the customer's Azure tenant.

The hosting option is chosen when the model deployment is configured in Microsoft Foundry. With either choice, Anthropic operates the Claude models and handles conversation data as an independent processor for Microsoft, so Pieter's handover notes should record both the option and the operator.